**Worked example: automating morning NDA intake in Claude Cowork**

A legal team receives NDAs throughout the day and wants them screened before work starts. The team uses `/review`, the Commercial Legal plugin skill that checks a contract against a playbook.

First, the team lead tailors the skill. A plugin skill is a starting point, so after triaging an NDA and giving feedback, she asks:

```
Make what we've done in this task so far into a skill, or edit the
/review skill with my feedback.
```

Next she checks connectors, since each tool Claude uses needs one. DocuSign is optional for NDA triage alongside Google Drive and Microsoft 365, but her workflow sends cleared NDAs for signature there, so she connects it. The permissions and access remain under her control.

She could open **Scheduled** in the sidebar, but she asks Claude directly:

```
Set up a scheduled task for weekdays at 9am: run /review on every file
in NDAs/Intake that wasn't there on the last run. Route cleared NDAs to
DocuSign for signature and move them to NDAs/Processed. For anything
with exceptions, write the triage card to NDAs/Exceptions and post the
list to #legal-nda-review in Slack so counsel picks it up.
```

Each weekday at 9:00 AM, only new files are reviewed. Executed copies land wherever the DocuSign envelope settings already send them.

Finally, she shares the customized `/review`. It now holds the full playbook checklist, approved jurisdictions and escalation triggers, so requesters and paralegals all screen NDAs alike and counsel sees only the paper that needs them.